`redacted` is a content block type that only the platform emits in Claude Managed Agents (beta). It stands in for content that Anthropic model policy withheld, and it has no fields besides its type:

```json
{"type": "redacted"}
```

Clients cannot send it back. When a user event includes such a block, the API rejects the event with a 400 error, so remove these blocks from any agent content that you reuse.